Jonas, a CFO, wants to click through wallet discrepancies on his own screen and also bring a printable version to a board meeting. He asks whether he must choose one format.

He gets both. The tres-asset-balance-validation skill in the TRES Finance plugin for Claude Code, which validates TRES Finance wallet balances against DeBank, ends by creating two outputs and saving both to the outputs directory.

The first is an interactive HTML file. It is dark-themed and has filter buttons, collapsible wallet cards and a dedicated DeFi Positions section per wallet. The second is a PDF report built with reportlab, laid out in landscape A4 with all wallet tables expanded.

Jonas can use the filter buttons and collapsible cards in the HTML file to work through individual wallets. The PDF suits the meeting, since no wallet table in it is collapsed.